"We needed a model with a massive context window that didn't degrade in performance as data volume increased" is how one executive described the scale requirement for an AI sales platform later built on Claude. He paired it with an early lesson about the product: transcribing calls fell short, since sales teams needed action and not more text. The speaker was Stewart White, VP of Growth at Attention, quoted in Anthropic's case study of the company.